# Design note: how storage needs shape retention in Claude API features

Claude API features differ in whether they need to store anything, and Anthropic's approach to retention follows from that difference.

**Features that need no storage.** When a feature can work without keeping customer prompts or responses, it might be eligible for zero data retention (ZDR). Eligibility is a possibility here and does not follow automatically, so confirm it for each feature in a design.

**Features that must store data.** For these, Anthropic aims for the smallest retention footprint it can achieve, under the following commitments.

*Scope.* Anthropic keeps only what the feature technically needs in order to function. Conversation content, meaning your prompts and Claude's outputs, is not retained by default.

*The exception for Covered Models.* Models that Anthropic designates as Covered Models require 30-day retention, unless your organization qualifies to use them with zero data retention. The choice of model can therefore change the retention behavior of an application whose other parts stay the same.

*Use.* Whatever is retained does not go into model training unless you give express permission.

*Duration.* Retained data is purged on the shortest practical time to live (TTL), the period for which stored data persists before removal. Anthropic also aims to let customers control how long their data is kept.

**Consequence for a design document.** Retention details are published per feature. Each feature's documentation page says what the feature holds and, where a specific TTL applies, the duration. Record those details for every feature the system uses, and note whether the chosen model is a Covered Model.